API spans, the OpenTelemetry spans from the Claude API side of a request, connect to an application's own traces when the Anthropic SDK is called from inside one of the application's spans. A span records one operation in a trace. The result has three nested levels: the application span contains the SDK span, and the SDK span contains the API span.